**Design note: where administrator policy outranked other settings in Claude Code 2.1.282**

Claude Code reads configuration from several places, among them managed settings that an organization controls and project or local settings files. Version 2.1.282, released September 24, 2026, adjusted how these interact in four areas.

**Telemetry.** Project and local settings stopped honoring OpenTelemetry variables that turn on export, set the export endpoint, or capture content. `CLAUDE_CODE_ENABLE_TELEMETRY` and `OTEL_LOG_*` were the named examples. The release also made the outcome visible: a startup notice, along with entries in `/status` and `claude doctor`, listed the telemetry variables in a project's settings files that were ignored or that turned telemetry off.

**Sandbox exclusions.** Entries for `sandbox.excludedCommands` coming from project and local settings were ignored under either of two conditions. The first was `allowUnsandboxedCommands: false` set in managed settings or through `--settings`. The second was `allowManagedDomainsOnly: true` set in managed settings. Only the first condition could be met through `--settings`.

**Broken policy on Windows and WSL.** An admin policy in HKLM (the machine-wide registry hive) or in `managed-settings.json` can be present yet invalid or unreadable. After this release, such a policy kept two user-writable locations from applying: HKCU (the current user's hive) and WSL's `/etc/claude-code`. A damaged admin policy therefore did not hand control to those locations.

**An opt-in for Chrome.** One addition gave administrators a way to permit something. The managed setting `allowClaudeInChromeWithManagedMcp` lets `claude --chrome` run while an exclusive `managed-mcp.json` is in force, and the error displayed when Chrome was blocked started naming that setting.